# Default instructions and a custom file compared in the Claude Code Security Reviewer

The Claude Code Security Reviewer, a GitHub Action in the repository anthropics/claude-code-security-review, filters its results to reduce noise and focus on real vulnerabilities. The findings it tries to filter out are false positives, which are reported issues that are not real vulnerabilities. The filtering criteria can come from either of two places.

| | Default instructions | Custom file |
|---|---|---|
| When they apply | No custom file is provided | A file is named in the `false-positive-filtering-instructions` input |
| Who supplies them | They are included with the action | The organization writes them |
| Content | A comprehensive set of exclusions and criteria | Plain text in three main sections |
| Intended fit | Most applications, according to the documentation | The organization's specific environment and requirements |

A custom file divides its content by purpose. Under HARD EXCLUSIONS go the patterns to be excluded from findings automatically. SIGNAL QUALITY CRITERIA takes the form of questions, which are used to judge whether a finding is a real vulnerability. The last part, PRECEDENTS, offers specific guidance on the security patterns commonly seen in the organization's environment.

For anyone who wants to see a finished custom file, the repository includes `examples/custom-false-positive-filtering.txt`. The documentation describes it as a complete example, and it is tailored to a modern cloud-native application, whereas the defaults are tuned to work well for most applications.